**The `/callback` handler in the Zoom plugin's example**

`/callback` is the example route in the partner-built Zoom plugin's token-lifecycle guide (anthropics/knowledge-work-plugins) that receives a Zoom authorization code and exchanges it for tokens. It POSTs to `https://zoom.us/oauth/token` with `grant_type: 'authorization_code'`, the `code` and the `redirect_uri`, then saves the returned tokens. An `invalid_grant` error means the code expired (error 4733) or was already used, and the handler asks the user to re-authorize.

```javascript
app.get('/callback', async (req, res) => {
  const { code } = req.query;
  try {
    const response = await axios.post('https://zoom.us/oauth/token', {
      grant_type: 'authorization_code',
      code: code,
      redirect_uri: process.env.REDIRECT_URI
    }, ...);
    await saveTokens(response.data);
  } catch (error) {
    if (error.response?.data?.error === 'invalid_grant') {
      res.send('Authorization code expired. Please re-authorize.');
    }
  }
});
```